As Model Context Protocol (MCP) adoption scales across regulated industries and large organizations, enterprise teams keep meeting needs that the protocol itself does not yet address. Examples fall under configuration management, scalability and resilience, gateway behavior, audit and compliance, identity propagation and authentication integration. Finding and writing down these production requirements gaps is the job of a community Interest Group, the MCP Enterprise Interest Group, often shortened to Enterprise IG.